An auto repair shop owner pitching fleet maintenance to a courier firm wants to know which business words make an email sound fake. Anthropic's small-business plugin answers through the Slop Test, a reference file in its outreach-composer skill that Claude is told to run on every draft. It treats certain phrases as filler, meaning they occupy space without carrying meaning, and gives a reason for cutting each group.

"Reach out," "circle back" and "touch base" belong to a corporate register that almost no owner actually uses. "Leverage," "utilize" and "solutions" go because nobody says them out loud. "Synergy," "align" and "unlock" are instantly recognizable as generated. "Excited to" is cut because manufactured enthusiasm reads as fake. All of these come out of a draft to the courier firm.